Well over a hundred sub-agent runs can accumulate when all fourteen rounds are used, and dozens are to be expected in any case. Someone on a subscription is advised to look at `/usage` first. Someone with an API key can cap spending by putting `--max-budget-usd <amount>` on the unattended `claude -p` command, which halts the run when that much has been spent; repeating the command picks the run up again. These figures and controls apply to `/math-proof:siege`, the multi-agent skill of Anthropic's math-proof plugin for Claude Code.